An associate reruns the same AI review of a supply agreement and gets a different list of problems each time, so she no longer trusts any single pass. Spellbook heard this complaint from customers, who told the team, in effect, "I feel like I have to run it three or four times to find everything." In response, Spellbook moved its review surface from Sonnet 4.6 to Opus 4.6. The company also tests for this directly: one check runs the same contract review, with the same prompt and the same contract, ten times in a row and scores how consistently issues get flagged. The reason is that a lawyer only trusts a review they don't have to repeat.